**What exactly should I type into Claude Cowork to get an AWS cost anomaly report?**

Put your billing CSV, tag-to-team mapping and last month's report in one folder, give Claude access to it in the Claude desktop app, and use the prompt suggested by Claude Academy:

```
Compare this month's AWS costs to the trailing three-month average by service and tag:team. Flag any line more than 20% over trend, trace each to the workload or change behind it, and write the cost-anomaly report with an owner and recommended action for every item. Put a one-line summary for the infra channel at the top.
```

It names a baseline, a threshold, a cause for each flagged line, an owner with an action, and a short summary.